Every Friday a language school's admin tool asks Claude to update an attendance workbook. Each run begins in an empty workspace, so the developer's script rebuilds last week's file from scratch first.

The rebuild can go. Containers used by the Claude API's code execution tool, the sandbox where Claude runs code, persist for 30 days and can be reused across requests. Reusing one keeps its files available. The application reads `container.id` from a response and passes it as `container` on later requests, as in this Python SDK call:

```python
container_id = response.container.id

response = client.messages.create(
    model="claude-opus-5-6",
    max_tokens=16000,
    messages=messages,
    tools=tools,
    container=container_id,
)
```

A later response may have no `container`, in which case the stored ID stays in use. Because persistence lasts 30 days, the school should keep its own copy of the finished workbook for the full term.